**Reading a search hit: what each credential string tells you**

Code in a `limited` cloud sandbox of Claude Managed Agents (beta) can't count on every Claude API call being accepted, so those calls have to be found and moved. The work starts with a text search over the files, repositories, agent prompts and deployments that your sessions use.

| String found | Kind of credential |
| --- | --- |
| `ANTHROPIC_API_KEY`, `sk-ant-`, `claude_code/routines` | API key or Claude Code routine token |
| `ANTHROPIC_AUTH_TOKEN`, `ANTHROPIC_PROFILE`, `fdrl_` | Claude API access token |
| `ANTHROPIC_ENVIRONMENT_KEY`, `ANTHROPIC_WORK_SECRET` | Self-hosted worker credential |

The lower two rows matter because credentials other than API keys can fail on the restricted calls too. Look through your vault credentials as well, for API keys from any Claude organization. Then link each key to the sandbox code that calls the Claude API with it.

**Finding the owner.** If code sends the token to a `/v1/claude_code/routines/` URL, it is a routine token. Never test it, since a valid request starts a run. Ask the routine's owner for the Organization ID, or switch to the claude.ai organization that owns the routine and read the ID in claude.ai > Settings > Account. With any other key, call the Claude API from outside the sandbox and note the `anthropic-organization-id` response header.

**Interpreting the ID.** Compare it with the Organization ID of the session's organization, meaning the one that runs the session. The Claude Console shows that value in Organization settings. A mismatch makes the credential another organization's key, unless the owner is on your list of trusted organizations. Routine tokens get no such exception: one from a trusted organization is still treated as another organization's key.